A veterinary chain's scheduling agent asks an inventory agent and a staffing agent for help during the day. At month's end, a large background review of every clinic should use a separate reporting agent. The developer wonders where each agent gets registered.

Claude Managed Agents (beta) keeps two independent lists in the `multiagent_20261001` block. `subagents.predefined_agents` is the roster, the agents the scheduling agent delegates to. `workflows.predefined_agents` names the existing agents available to a workflow run, the background execution of a program that runs many agents in phases.

```python
multiagent={
    "type": "multiagent_20261001",
    "subagents": {"type": "enabled", "predefined_agents": [...]},  # inventory, staffing
    "workflows": {"type": "enabled", "predefined_agents": [...]},  # reporting
}
```

Each list in this Python block holds up to 20 entries, and both accept the same entry forms. The type isn't available on Amazon Bedrock, which takes only `coordinator`.